**Capacity and routing plans for Claude Sonnet 5.6**

A heavy workload on the Claude API should shift in stages when it goes from Claude Sonnet 5.5 to Claude Sonnet 5.6. Workloads from Claude Haiku 4.5, Sonnet 4, Sonnet 4.5, or Sonnet 4.6 face two other infrastructure steps. Those that reach the model through Claude Models on Google Cloud (Google managed) need replacements for their regional endpoints. Those that hold a commitment need a capacity plan that leaves out the service it covers, Priority Tier.